The Claude Tag API is a beta API available only to Claude Enterprise organizations, and the Anthropic Terraform provider uses it to manage Claude Tag. Its beta header is `experimental-claude-tag-2026-10-21`. When you work through Terraform, the provider sends that header for you. Going through Terraform doesn't exempt you from the API's rules: the Claude Tag API's setting values, rate limits, and error codes apply to what the provider does.